**Federated and OAuth authentication for Java clients**

Choosing a workspace for an OIDC (OpenID Connect) federation token exchange became possible in Java on 2026-05-05, with Anthropic Java SDK 2.29.0. The day before, on 2026-05-04, the client had gained Workload Identity Federation, interactive OAuth, auth profiles and headers set via the environment. Those four capabilities came in release 2.28.0.